**Q: How do I get the keys to verify grants from a self-hosted Claude Managed Agents deployment, and how long can I cache them?**

Ask the deployment's operator for two things: the deployment's issuer URL and the key set at its `jwks_uri`. As the authorization server's administrator, you trust both for workload authorization grants, the JWTs that the deployment signs and trades for MCP server access tokens.

Upkeep depends on how you load the keys. If your server fetches the key set, keep it for 5 minutes at most. If you paste it into configuration, replace it at once with each whole new set. When you have registered a client for the deployment, replace the pasted key set in that client too.